**A cheaper config already failed my eval. Why retest it?**

*When I compared Claude models and effort levels, the cheaper combination flunked. I've since cleaned up the prompt, but I consider that option ruled out. Am I wrong?*

Yes, because that verdict expired when the prompt changed. The failing score was earned under the old prompt, and cleanup can make a previously failing cheaper combination of model and effort viable. In one measured migration, the mid-tier model at low effort scored 0.64 under the dated prompt. After a cleanup driven by reading transcripts, done on the frozen model, that same combination scored 0.98. An eval-driven cost search therefore retests one cheaper combination after the prompt climb: one effort notch lower, or one tier lower at the effort that just passed.